Logging out of the Claude Office add-in leaves Excel, PowerPoint and Word conversations in place. Whether they show in chat history depends on the next sign-in. They stop appearing if the user signs in with a different gateway URL, Microsoft Foundry resource, Google Cloud project or AWS account, and they return once the user signs in with the earlier details. The same thing happens when IT adds or removes a gateway in front of Foundry or Vertex AI. While hidden, they still count toward the 50 conversations that each app keeps.